**Feedback landing on the wrong essay**

A teacher who codes sends a term's essays to Claude in bulk and pairs the first output with the first essay, the second with the second, and so on. Some comments end up attached to the wrong work.

With the Claude API's Message Batches API, results are not guaranteed to be in the same order as the requests. The `MessageBatch` object's `results_url` points to a `.jsonl` file holding the results, and it is specified only once processing ends, so it is null before that. To pair results with requests, she uses `custom_id`, the ID she supplies for each request when creating the batch. It must be unique within the batch and have 1 to 64 letters, digits, underscores or hyphens, such as `essay-017`. She looks up each result by its `custom_id` and ignores position.